**Errors that end scripts instead of stopping the turn**

Most stops in a Claude Managed Agents (beta) session with async tools leave scripts open, but certain errors end the thread's scripts and aren't stops at all. Some of those belong to a class defined by a single field. To check for membership, look at a `session.error` event and read the type of its `retry_status`, written `RetryStatus` in C# and Go and `retryStatus` in Java and PHP. The type `exhausted` makes it an `exhausted` error.